**Q: What happened when Claude Tag misdiagnosed a bug at Firecrawl?**

Anthropic's case study describes a bug in Firecrawl's agent product where a follow-up question displayed the previous answer's results table. Claude, working through Claude Tag, Anthropic's agent for team channels, first blamed how the frontend polled for results, while flagging the server as a possibility.

Claude then tested its own fix and saw that the bug was still there. It kept looking and found the real cause in the agent's backend sandbox, which was saving files one folder too deep. The nine-line fix it wrote passed all four production QA checks. Firecrawl's team closed the frontend pull request instead of shipping a fix that wouldn't have worked.